**`max_tokens: 2048` on the advisor: what testing showed**

`max_tokens: 2048` is the recommended starting cap for the beta advisor tool in the Claude Messages API.

```json
{"type": "advisor_20260301", "name": "advisor", "model": "claude-opus-5-6", "max_tokens": 2048}
```

Compared with no cap, it reduced mean advisor output roughly 7x on Anthropic's hard reasoning benchmark, to about 630 to 840 tokens, with no detectable quality degradation. A cap of 1024 gave roughly 10x, or about 370 to 480 tokens, but truncated around 10% of calls. With n = 40 per configuration, accuracy differences were within noise, so validate on your own workload.